**Checking something: the EEOC's 2023 AI guidance was still live in spring 2026, yes?**

Yes, per the AI Governance Currency Watch in the AI Governance plugin of Anthropic's claude-for-legal repository. As of May 2026, the file lists the 2023 AI guidance from the EEOC (Equal Employment Opportunity Commission) as still in effect, and it says to watch for a notice-and-comment rule. In the same US federal list, it cautions that executive orders change with administrations and tells readers to verify current policy. The file was last verified on 2026-05-10 and asks that any date, threshold or obligation be checked against a current source before it is relied on.